A Safety Case is the notice that Enterprise Frontier Safeguards (EFS) produces on Amazon Bedrock when automated review spots possible misuse in Claude traffic. It takes the form of a Case file written to the EFS storage bucket under `review-cases/`, and it lists the transcripts that were flagged. The bucket may be held by the platform or by its end customer. Whichever party holds it should read the listed transcripts and investigate the Case.